`block.TryPickText(out var textBlock)` is the condition that the Anthropic C# SDK offers for extracting text from a content block, one of the pieces of a Claude API reply. Placed in an `if` statement, it lets the body run for a text block and supplies `textBlock`, whose `Text` property is printed. The check is repeated for every block in `message.Content`.

```csharp
foreach (var block in message.Content)
{
    if (block.TryPickText(out var textBlock))
    {
        Console.WriteLine(textBlock.Text);
    }
}
```